**Two routes to an entry box: Approach A and Approach B compared**

FORMS.md in the pdf skill (anthropics/skills repository) offers Claude two main ways to position text on a non-fillable PDF form. Approach A, Structure-Based Coordinates, calculates positions from extracted data. Approach B, Visual Estimation, measures them on page images.

**Input.** Approach A reads form_structure.json, which holds text labels and row boundaries extracted from the PDF. Approach B begins by rendering the pages with `python scripts/convert_pdf_to_images.py <input.pdf> <images_dir/>`, then goes on to rough pixel estimates of labels, entry areas and checkboxes, zoom refinement, creation of fields.json with the refined image coordinates, and bounding-box validation, for five steps in all.

**Arithmetic.** In Approach A, a text field's entry box starts 5 after the label ends (label x1 + 5) and runs to the next label's x0 or the row boundary. Its top matches the label's top, and its bottom is the row boundary line below or label bottom + row_height. In Approach B, the calculation translates a measurement in a zoomed crop to the full image: full_x = crop_x + crop_offset_x and full_y = crop_y + crop_offset_y. A box at (52, 18) in a crop that starts at (50, 120) lands at entry_x0 = 102, entry_top = 138.

**Output.** Both write fields.json, with a `pages` list (page number and dimensions) and a `form_fields` list. An Approach A text entry looks like this:

```json
{
  "page_number": 1,
  "description": "Last name entry field",
  "field_label": "Last Name",
  "label_bounding_box": [43, 63, 87, 73],
  "entry_bounding_box": [92, 63, 260, 79],
  "entry_text": {"text": "Smith", "font_size": 10}
}
```

Here the entry box starts at 92, the label's x1 of 87 plus 5. The sample checkbox entry uses `{"text": "X"}` for `entry_text`.